# Code review: a draft `autoModeRules` value for Claude Desktop on 3P

An administrator submitted this value for `autoModeRules`, the managed-configuration key (version 6.28899.2 and later) that adds an organization's rules to Auto mode, where Claude decides which actions need approval.

```json
{
  "environment": ["Build server ci.example.com"],
  "softDeny": ["$defaults", "Publishing packages"],
  "hard_deny": ["$defaults", "Any web fetching"],
  "classifyAllShell": true
}
```

**`softDeny` is not a member.** The four lists are named `allow`, `soft_deny`, `hard_deny` and `environment`. An unknown member makes the value malformed, and a malformed value turns Auto mode off on the user's device until someone corrects it. The intended list is `soft_deny`, for actions blocked unless the user asked for them.

**`environment` lacks `$defaults`.** This list names the hosts, repositories and services Auto mode trusts. Without `$defaults` at the start, it can replace the built-in rules.

**The `hard_deny` line expects too much.** That list covers actions blocked even when the user asked, but a model applies these rules, so they are not a boundary. If a tool must be blocked for certain, it belongs in the separate `disabledBuiltinTools` key.

**`classifyAllShell` is valid.** In Auto mode this boolean suspends permission rules that allow Bash or PowerShell commands, so more of Claude's commands will wait for the check. The draft has no `allow` list, which would hold exceptions to the soft deny rules.

Revised value:

```json
{
  "environment": ["$defaults", "Build server ci.example.com"],
  "soft_deny": ["$defaults", "Publishing packages"],
  "hard_deny": ["$defaults"],
  "classifyAllShell": true
}
```